**The `tools` list and mid-turn messages from Claude Sonnet 5.5**

The `tools` list (`Tools` in the C# and Go SDKs) can include a tool that lets Claude Sonnet 5.5 send the user a message. It serves the moments in a long turn when the user has to see exact text, for instance a code snippet or a question the model needs answered. Declare it in the session's first request so that the list stays the same afterward. Also instruct the model to reserve the tool for that kind of content and nothing else.